**How far can event comparison go for Claude Tag path changes?**

*Long-time Activity Feed user, new to Claude Tag. If I keep every rule event, will I catch each change to an entry's paths?*

No. You can see a change in how many path patterns exist, because rule events carry `path_pattern_count`. A rewritten path pattern or path prefix is invisible to that comparison, for a domain entry and for a credential in a Bundle alike, since the events never hold path text. Read the domain entry or the credential through the Claude Tag API to get the wording as it stands now. One exception applies: a read-only credential's paths appear only in claude.ai. The Claude Tag API is in beta and is available to Claude Enterprise organizations only.